Daniel keeps a database table that records who was put into which team in his firm's Claude Enterprise organization. He is designing the columns and wants to know what comes back after each addition.

The Claude API's Add RBAC Group Member endpoint, `POST /v1/organizations/rbac_groups/{rbac_group_id}/members`, adds a User to an RBAC Group and returns an `RBACGroupMember` object with five fields:

- `type`, the object type
- `created_at`, when the User was added
- `email`, the User's email
- `rbac_group_id`
- `user_id`

All five are strings, so Daniel can map them straight to columns, with `rbac_group_id` and `user_id` identifying the group and the person. The RBAC Groups API is available to Claude Enterprise organizations only, and additions to groups provisioned by an identity provider (source type `"scim"`) are not possible through it.